**Decision guide: will the Claude Security plugin fit your Claude Code setup?**

Claude Security is Anthropic's vulnerability-scanning plugin for Claude Code, currently described as a beta. The questions below cover access, scope and method.

**Am I eligible?** If you are a Claude Code user, yes. Anthropic opened the beta to all Claude Code users.

**Does it run where I work?** The plugin is available in the Claude Code terminal, in the VS Code extension and in the desktop app. A developer working in any of those three can use it.

**Will it accept my repository?** The condition is whether you can clone it. Any repository you can clone is one the plugin works on.

**How much code should I scan?** There are two choices:

| What you want checked | Scope to choose |
|---|---|
| The entire project | A whole codebase |
| Work you are about to commit | Only your changes, before you commit |

**How are the results checked?** A scan starts with the plugin mapping your repository. It then dispatches agents to search for vulnerabilities. Each finding, meaning each vulnerability those agents report, is verified by separate agents rather than by the ones that did the searching.